The Slack × Claude Managed Agents quickstart in anthropics/claude-quickstarts, which answers Slack mentions with an agent that Anthropic runs, has five prerequisites. It needs Bun, a public HTTPS tunnel such as ngrok, and `@anthropic-ai/sdk` ≥ 1.0.0. It also needs Anthropic auth, either by running `ant auth login` once or with an API key from platform.claude.com. The remaining requirement is the `ant` CLI at version 2.0 or later, installed with:

```bash
brew install anthropics/tap/ant
```